**Handing off a task in Claude Code and getting a summary back**

Someone working in Claude Code may want a piece of work done apart from the main conversation, with only a short, focused account of the result coming back. Claude Code supports this through delegation to isolated assistants, each of which operates separately in its own context window and reports with a summary. These assistants are called subagents.